**I do academic research and have avoided asking Claude about papers in PDF form, since it seems like a black box. Where do citations help, and is my kind of work a good fit?**

Research is one of the settings where Claude's citations feature helps most. The feature is particularly valuable in professional, academic or research contexts, where accuracy and source attribution are critical. With citations on, Claude shows its work and acts as a transparent research assistant instead of a black box. Its response includes structured citation data that points to the specific document, the page numbers and the exact text behind each statement, so you can check a claim against the paper itself. When using Claude with Amazon Bedrock, you enable this by adding `"citations": {"enabled": True}` to the document dictionary for the PDF.